A craft brewery wants its recipe-scaling agent to run scripts on a machine in the brewhouse office. The contractor doing the move lists what that machine must now provide: shell commands, file handling, and a way to look up hop prices on the web.

The third item can come off the list. In Claude Managed Agents, a `self_hosted` environment shifts the file and bash tools of the prebuilt toolset `agent_toolset_20260401` to the developer's own worker, and that worker has to supply and run them. The web tools stay where they were. `web_search` and `web_fetch` always run on Anthropic's servers, in `self_hosted` environments as well as `cloud` ones.

So the contractor provides a worker for bash and the file tools. For hop prices, the contractor sets `enabled: true` on the web tool that the job needs in the toolset's `configs`, and adds known sites to `allowed_domains`.